A tutoring app built by Beatriz lets teachers rewrite Claude's base instructions during a lesson. The update call returns without an error, but the session keeps running with the original text, and she has spent an afternoon looking for a bug in her code.

Her app passes system prompt options to `applyFlagSettings()`, the TypeScript Agent SDK's `Query` method for changing settings on a running session in streaming input mode. Only some keys take effect mid-session, and the system prompt options are not among them. They are resolved once at startup, so the running session keeps the original value even though the call succeeds.

Changing them requires starting a new session. When a teacher saves new instructions, Beatriz's app has to begin a fresh session with those system prompt options, and it shouldn't treat the successful call as a sign that the prompt changed.